Finding a tool runner in an Anthropic SDK is no guarantee that the SDK can summarize conversation history on the client. A PHP or C# developer, like one working in Go or Java, has the runner but not the `compaction_control` option. For a Claude API tool loop in any of those four languages, compaction at a token threshold is handled by the server: add the `compact_20260112` edit to `context_management` on the request.